Evaluating tools for a small legal department, a solo in-house lawyer wants a sample answer before spending any time on configuration. He also needs to know what assumptions that sample rests on.

When the practice profile is unconfigured, saying "provisional" to the use-case-triage skill in Anthropic's ai-governance-legal plugin (claude-for-legal repository) starts provisional mode. Triage runs normally on generic defaults: middle risk appetite, lawyer role, US jurisdiction and no registry. With no registry of decided use cases to match, the skill classifies by general AI governance principles instead.

The reviewer note and every finding block carry the tag `[PROVISIONAL]`. The output closes by saying it was "a generic run against default assumptions" and recommends `/ai-governance-legal:cold-start-interview` for output calibrated to his registry, jurisdiction and risk appetite.